Doppel triages alerts across its social engineering defense platform without an analyst. As of mid-November 2026, false-positive takedowns stayed under 0.1% of the alerts Doppel acted on. Among confirmed mitigations, the median time from request to mitigation was under 30 minutes. These figures appear in Anthropic's case study of how Doppel builds phishing defenses with Claude.